**Tunnel's healthy, certificate registered, but the private MCP server behind it uses OAuth. Doesn't going through the tunnel log Claude in for me?**

No. An MCP tunnel on Claude Platform (research preview) moves traffic from Claude to an MCP server in your private network, and that is all it does for the server. It never authenticates to the upstream server. If that server expects OAuth or a bearer token, the Claude Managed Agents session needs a separate credential for it.

In the Claude Console's **Create session** dialog box, find the card for the tunneled server, click **Connect**, and save the credential in a vault, which is where a session's credentials are kept. When the card shows **Needs vault** instead, add a vault under **Credential vaults**.